Running `ant apply` syncs version-controlled files that describe Claude Managed Agents (beta) agents, environments and skills, using `claude-lock.json`, where an agent's ID is recorded. To build the agent that a web page describes, for example, fetch the page, write files under `agents/<agent-name>/`, and then run:

```
ant apply
```

Beyond syncing, the `ant` CLI drives the API from the shell and offers `--transform` and `@file` inlining for that work.